Grace supervises a hotel group's reservations team. She wants each agent's summary and the call outcome saved when the line drops, and she asks her developer what remains once the calling feature is live.

Her two questions match the last two stages of the Zoom Phone lifecycle in the phone skill of the partner-built Zoom plugin for Claude, kept in Anthropic's knowledge-work-plugins GitHub repository. Stage six, Post-call, saves the call notes or disposition, meaning the recorded outcome, along with recording or voicemail links, which are optional. Stage seven, Operate, is the ongoing work: tracking deprecations and applying updates to endpoint and event mappings. Grace's developer stores notes and disposition after each call, adds recording or voicemail links if the team wants them, and keeps watching for deprecations after launch.